**My method receives an `OutputStream`, not a filename**

*The interface I implement passes in a stream, and the caller decides where it leads. `Files.copy` examples all target a path. How do I fill that stream from a download in the Anthropic Java SDK?*

Call `transferTo` on the response body. A download returns a binary `com.anthropic.core.http.HttpResponse`, and `response.body().transferTo(...)` writes its content to any `OutputStream`, including the one that your caller supplies. This version targets a file stream:

```java
try (HttpResponse response = client.files().download(params)) {
    response.body().transferTo(Files.newOutputStream(Paths.get(path)));
} catch (Exception e) {
    throw new RuntimeException(e);
}
```

For your interface, swap `Files.newOutputStream(Paths.get(path))` for the stream that was passed in. Keep the try-with-resources statement around the response. Here `client` is an `AnthropicClient`, `params` is the download's params object, and `path` is a file location.